A university instructor, Dr. Okafor, wants student agents to reach only the course API and one family of sites, and would rather not write code to reject every other host one request at a time.

In `srt-proxy`, the HTTP proxy of Anthropic Sandbox Runtime, the opening exchange with the decider (the process that approves requests) covers this. The proxy speaks first, with exactly:

```json
{ "t": "hello", "proto": 1 }
```

The decider answers with the same version and two egress lists, and nothing else:

```json
{
  "t": "hello",
  "proto": 1,
  "allowedDomains": ["api.example.com", "*.example.org"],
  "deniedDomains": []
}
```

Entries are lower-case DNS names, `*.` wildcards of two labels or more, or IP literals, each with an optional `:port`. A CONNECT to a host outside the lists, or on the denied list, is refused with 403 without asking the decider.